**I'm bookmarking links for Claude Fable 5.1, and I figured the system card and the system prompt would both be somewhere in the developer docs. Am I right?**

Only one of them is. The two documents live on different sites:

- The system card, which reports safety evaluations and deployment decisions for Claude Fable 5.1 and Claude Mythos 5.1, is on www.anthropic.com: https://www.anthropic.com/claude-fable-5-1-mythos-5-1-system-card
- The system prompt, which Claude Fable 5.1 uses on claude.ai and in the Claude apps, is in the Claude Platform documentation on platform.claude.com: https://platform.claude.com/docs/en/release-notes/system-prompts/claude-fable-5-1

So your bookmark for the prompt points to the developer docs, while the one for the card points to Anthropic's main website.